Two Anthropic account IDs can belong in one resource control policy (RCP) exception. The first, `804820989669`, serves customer-owned storage on Amazon S3 in the Enterprise Frontier Safeguards beta. The second is needed when two conditions hold: your deny statement covers AWS KMS actions, and a Claude Platform workspace also uses a customer-managed encryption key in AWS KMS. Anthropic's calls to that key originate from a different account, so add `915198916910` too.